**`You cannot dynamically configure MCP servers when an enterprise MCP config is present`**

This message is the startup error that self-hosted Claude Code sessions exited with before v2.1.229 when the runner host had the enterprise-scope `managed-mcp.json` file. From v2.1.229, Claude Code skips the MCP servers that Anthropic's control plane delivers, apart from a few exceptions, and no longer exits for this reason. The runner is the process that executes cloud sessions in a self-hosted environment, which is in public beta on Team and Enterprise plans.